**Q: What are the k12-teacher-skills rubrics ultimately trying to achieve? What does "good" AI-made teaching material look like to their authors?**

Learning Commons and Anthropic, who jointly developed the evaluation rubrics in the GitHub repository anthropics/k12-teacher-skills, state their goal as AI-generated instructional materials that are explainable and can be tied to authoritative sources. They name three kinds of source that every output should trace back to: validated academic standards, learning science research, and high-quality instructional materials. The evals README adds that an output should trace back to these sources themselves, "not an approximation of them." Under that goal, a generated lesson plan that only resembles a standard, without being traceable to the validated standard, falls short of what the authors are aiming for.